**Running Claude apps gateway on ECS Fargate. Where's the audit log? I can't find a file.**

Look in CloudWatch. Claude apps gateway emits both its audit events and its operational logs on stderr. In the example AWS deployment on Amazon ECS with AWS Fargate, the `awslogs` log driver picks up that stream and delivers it to the log group named `/ecs/claude-gateway`.

That automatic delivery belongs to the Fargate track. If you deploy the gateway on Amazon EKS instead, pod logs don't arrive in CloudWatch by default, and you have to install a log collector first. These stderr logs are also separate from Claude Code client telemetry, which the gateway relays to whatever destinations you list in `telemetry.forward_to`.